A language-learning app written in Python has Claude compose long graded reading stories and hand each one to a `save_story` function. Learners watch an empty screen for a long time, because the Claude API by default buffers and validates each tool-input parameter before streaming any of it.

Eager input streaming turns that buffering off for one tool, so fragments of the story arrive as they are generated. With the Python Tool Runner (beta), the option goes into the decorator, which passes it through:

```python
@beta_tool(eager_input_streaming=True)
def save_story(title: str, text: str) -> str:
    """Call this to save a finished reading story."""
    ...
```

The runner must have streaming on, since non-streaming requests ignore the setting. The API no longer validates the parameter, but `@beta_tool` on a function with typed parameters checks the parsed input and never runs the function on input that fails.